To get citations from a string of plain text without uploading a file, put the string straight into the Claude Messages API request. Plain text can also be referenced by a Files API `file_id`, but the inline route skips that upload. The string goes in the `data` field, and citations are switched on in the same `document` block, whose `source` is of type `text`:

```json
{
  "type": "document",
  "source": {"type": "text", "media_type": "text/plain", "data": "Plain text content..."},
  "title": "Document Title",
  "context": "Context about the document that will not be cited from",
  "citations": {"enabled": true}
}
```